Marcus teaches guitar from home and has used the same Hotmail address for years. He pastes student emails into Claude to sort out his lesson schedule, and he assumes anything more automatic needs a company IT department that he doesn't have.

The Microsoft 365 connector accepts his kind of account. On Free, Pro, Max, and Ultra plans, a personal Microsoft account, such as an Outlook.com, Hotmail, Live, or MSN account, can be connected with no administrator involved. It gives Claude access to two services, Outlook and OneDrive. Marcus connects using Claude on the web, selects **Personal account** if asked which account to use, and signs in with his Hotmail address. The plan matters here: Team and Enterprise plans support work or school accounts only, so a Hotmail account can't be connected on either of those.